# Encryption key events in organization webhooks

Organization webhooks are a beta feature of the Claude API (beta header `webhooks-2026-10-07`) through which Anthropic sends events about your organization to a URL that you register. Two event types report on customer-managed encryption keys (CMEK), the keys that your organization holds in its own key management service (KMS). The Admin API's term for such a key is an external key, which explains the prefix of both names.

`external_key.failed` is sent when your KMS keeps refusing to let Anthropic use a key. Typical causes are that someone disabled the key or removed Anthropic's access to it. `external_key.recovered` is the counterpart: after Anthropic has sent `external_key.failed`, the key works again when Anthropic uses it. A real refusal from the KMS is the only thing that starts this pair, and no test event exists.

A failure event looks like this:

```json
{
  "type": "event",
  "id": "whe_8c1d5e2a9f4b7036d1e8a5c2f9b40d73",
  "created_at": "2026-11-20T09:14:07.482913Z",
  "data": {
    "type": "external_key.failed",
    "id": "ekey_011CZkZFr7KpXc4nMgSvQh3w",
    "organization_id": "org_011CZkZBj9RsYd3wNcHvKq6t"
  }
}
```

The key's ID is `data.id`, with the prefix `ekey_`. There is no workspace field, because several workspaces can share one key. The `created_at` value records Anthropic's first attempt to send the event, so it isn't the moment of failure or recovery, and it can include fractional seconds, as it does here.

Alongside the webhook, Anthropic usually emails the organization members who can manage encryption keys, both on failure and on recovery. The failure email names workspaces that the KMS recently refused, though the list might be incomplete.